**Change request, with reviewer's comments: Agent Sandbox API move for self-hosted Claude Managed Agents**

*Request.* Move our sandboxes on Google Kubernetes Engine (GKE) from the Agent Sandbox `v1alpha1` API to `v1beta1`, and install the latest self-hosted Claude Managed Agents release in the same afternoon. The cluster runs GKE 1.35, and Argo CD syncs the charts automatically.

*Comment 1: split the work.* This cluster is before 1.36.3-gke.1767000, so the release upgrade has to finish first, and the move waits until we are sure that we will keep the new release. The order would differ on 1.36.3-gke.1767000 or later. There we would upgrade the server chart and then take our GKE version's migration path, leaving out the upgrade guide's `helm upgrade` for the sandbox chart.

*Comment 2: state the prerequisites.* The request should confirm each of these:

- The server is already on the latest release.
- That release's archive is at hand, and its images are pushed.
- The operator has Helm 3, or Helm 4.1.1 or later.
- The operator holds cluster administrator rights.
- Automated sync, here Argo CD's, stays off until its source matches our changes.

*Comment 3: list the steps in order.*

1. Get GKE to serve both APIs.
2. Edit each sandbox values file.
3. Switch each environment.
4. Store every object as `v1beta1`.
5. Record `v1beta1` as the only stored version.
6. Update owner references.

Add a final line for checking the migration after step 6.

*Comment 4: declare the impact.* The request says "no user impact", which is wrong. Sandboxes can stop working from the cluster upgrade until the move is complete. Attach the result of a rehearsal on a staging cluster, and pick a window when few sessions are running.